Extra projects in the results, or larger `distinct_user_count`, `distinct_conversation_count`, and `message_count` values, can show up in Claude Enterprise Analytics API project data dated November 20, 2026 (UTC) or later. Older days keep their original counts. The reason is a fix set for November 24, 2026 that picks up most of the project messages formerly missed, for example ones sent once a chat had moved into a Cowork cloud session. The endpoint involved is Get Chat Project Usage.